Three things should be verified ahead of time in a web integration of Zoom Virtual Agent: the host of the script, the Content Security Policy (CSP), and whether the environment is aligned, with `us01`/`eu01` as the values named. All three belong in preflight checks, according to the operational notes of the web reference map. That map is a file in the virtual-agent skill of the Zoom plugin for Claude, which is partner-built and published in the anthropics/knowledge-work-plugins repository on GitHub.